Land-survey software tends to produce long field labels. One firm's export flattens nested settings into keys like `station.north`, and a few run past seventy characters, such as `project.site.boundary.control_point.reference_frame.vertical_datum.epoch_year`. The firm wants its Claude Managed Agents agent (beta) to call these operations as custom tools, which the firm's own worker runs inside a self-hosted sandbox.

Property names in a custom tool's `input_schema` have their own rule. Each is 1 to 64 characters long and uses only letters, digits, underscores, dots, and hyphens. So `station.north` is valid with its dot, while the long key has to be shortened, for example to `vertical_datum.epoch_year`. A label with a space or a percent sign, like `slope %`, needs a new spelling such as `slope_pct`.

The tool's own `name` follows a different rule: up to 128 characters, with no dots allowed.